**Download load at pane start versus later refreshes**

Opening a pane of the Claude Office add-in means fetching the `url` of every admin-provisioned skill among the first 200, because the pane starts with no copies. Later passes fetch less: entries carrying inline `content` need no download, and a skill whose `sha256` hash is unchanged since its last load in that pane is reused. Scheduled bootstrap calls follow the same pattern. Claude for M365 on third-party platforms behaves this way whenever it reloads the `skills` array from the bootstrap endpoint.